**Q: With programmatic tool calling, I figured only Anthropic's server tools could be called from the script, and that each result still gets shown to Claude. Am I wrong?**

Both assumptions are mistaken. In programmatic tool calling (PTC) on the Claude API, Claude writes a script that calls tools, and the script runs in the code execution container. Whenever it reaches a tool call, three things happen in order:

1. The container pauses.
2. The call is executed, either client-side by your application or server-side on Anthropic infrastructure.
3. The result is handed back to the running code.

Client-side execution is therefore supported. The result also stays out of Claude's context, because the script is the one that receives it.